A ski-trip planner checks resort webcam and snow-report pages every morning. Its developer wants to write the look-only handlers first and leave clicking for later.

The browser use tool on the Claude API fits. One `browser_toolset_20260801` entry in `tools` gives a supported model such as `claude-opus-5-5` a set of member tools, which the application's own browser code (the executor) runs. Six members observe a page with very little input:

- `screenshot`, `get_page_text`, `read_console`, and `read_network` take only an optional `tab_id`, which defaults to the active tab.
- `find` adds a natural-language `query`.
- `zoom` adds a `region`.

Two of the six, `read_console` and `read_network`, are disabled by default and reach Claude only after being enabled in the entry's `configs`. The other four are on from the start. The tool isn't currently available in Claude Managed Agents.